**Q: Workday Developer Agent is just a general coding assistant with Workday branding, right?**

No, it has a narrower job. Workday Developer Agent is Workday's purpose-built agent for developing Workday Extend apps. It belongs to Workday and is made for that one kind of development. The agent is separate from the Claude Code plugin named Workday Developer Agent for Claude: the plugin is the piece that lets developers reach Workday's agent from Claude Code, while the agent itself does the file work on the Extend app.